**The OpenShell prover**

The prover is the NVIDIA OpenShell gateway component that checks proposed policy changes. As the OpenShell v0.1.2 policy advisor guide describes it, the prover answers four formal questions about each change:

- `link_local_reach`
- `l7_bypass_credentialed`
- `credential_reach_expansion`
- `capability_expansion`

Every "yes" answer becomes a categorical finding of its own. Findings carry no severity grade, and any one of them blocks auto-approval of the proposal.